An older version of the `anthropic` package in the Python environment is the likely cause when expected new features are missing after an upgrade of the Anthropic Python SDK. Even though the latest version was installed, the environment running the program is probably still using the earlier one. Printing the version at runtime shows which one is in use:

```python
import anthropic

print(anthropic.__version__)
```